In the runbook of a ticket-resale marketplace, a developer has written two assumptions about moving Claude's Slack setup to Terraform. The first says that a special header must be wired into the configuration. The second says that Terraform will get around the throttling that an old script ran into.

Both assumptions are wrong for the Claude Tag API, a beta for Claude Enterprise organizations only. Its beta header is `experimental-claude-tag-2026-10-21`, and the `anthropics/anthropic` provider sends that header itself, so the Terraform files need no line for it.

The API's own rules stay in force when the request comes from Terraform. The same setting values are valid, the same rate limits apply, and failures use the same error codes. The runbook should therefore keep its notes on Claude Tag limits and errors and drop the header step.